Productivity is the use case on Anthropic's Claude in Microsoft Foundry page that concerns business text. According to Anthropic, Claude can extract relevant information from business emails and documents, and it can categorize and summarize survey responses. The page also says Claude can "wrangle reams of text with high speed and accuracy." Anthropic states these abilities for Claude generally, without identifying a model version.